**I assumed every argument listed in a Claude tool schema had to be required. Can one be optional, with a fallback value?**

Arguments don't all have to be required. Take a `get_current_datetime` tool whose only argument is `date_format`. Its `input_schema`, the JSON Schema description of the arguments, gives `date_format` a `"default"` and leaves the `"required"` list empty:

```python
"input_schema": {
    "type": "object",
    "properties": {
        "date_format": {
            "type": "string",
            "description": "A string specifying the format of the returned datetime. Uses Python's strftime format codes.",
            "default": "%Y-%m-%d %H:%M:%S"
        }
    },
    "required": []
}
```

Because `"required"` is `[]`, no argument is mandatory, and the schema records `"%Y-%m-%d %H:%M:%S"` as the default format. A `get_weather` tool is the opposite case, with a string property "location" that is required.